A patent counsel at a firm is opening a freedom-to-operate (FTO) matter for a client. Partway through the setup questions he is asked how confidential the work is, and he wants to know what the choices are before answering.

The intake of the matter-workspace skill, in the ip-legal plugin of Anthropic's claude-for-legal repository, uses three confidentiality levels: standard, heightened and clean-team. The question comes up when he creates the matter:

```
/ip-legal:matter-workspace new novacorp-fto
```

The skill adds a note on two of the levels. Heightened prompts extra care in cross-matter settings. Clean-team is described as common in patent FTO work, which is the kind of matter he is opening. Whichever level he picks is written into the matter's `matter.md`, whose template has this line for it:

```markdown
**Confidentiality:** [standard / heightened / clean-team]
```